`ProcessedAt` filters the history during the catch-up step of a Claude Managed Agents reconnect (beta). A C# client goes through the whole event history to work out which calls are still waiting, and in that step it ignores every event that has no `ProcessedAt`. Such events also stay off the client's list of handled events. The live loop applies a similar test to tool confirmations, since a queued one can still be dropped:

```csharp
if (e.Value is BetaManagedAgentsUserToolConfirmationEvent echo && echo.ProcessedAt != null)
    Console.WriteLine($"Confirmation processed for {echo.ToolUseID}");
```

Here `e` is an event from the session's stream.